While experimenting, the developer of a campsite-reservation agent attached two credential vaults to a session draft, although the availability server needs a credential from only one of them. He is about to launch.

A little cleanup comes first. He is in the Claude Console's Create session dialog box, setting up a Claude Managed Agents session whose new agent uses a server behind an MCP tunnel, the Claude Platform research preview that routes traffic to private MCP servers. A vault holds credentials, such as the bearer token that this server requires.

Under **Credential vaults**, he removes the vault that the session does not need. Since one vault remains, he selects the checkbox confirming that he is authorized to use it. Clicking **Create session** in the dialog box then does two things: the Console saves the new agent and opens the session.